Talking through a half-formed idea to work out what one actually thinks is something Anthropic says more capable models make possible in a spoken session. By the company's account of July 23, 2026, when Claude Opus and Claude Sonnet became available for voice, Claude poses follow-up questions and extends the person's reasoning instead of delivering an answer. The exchange follows a sequence of listening, a pause to think, and a response, which is the turn-taking design of Claude's voice mode.